A toy company wants product roadmaps tagged "Unannounced" kept out of Claude, and its developer asks what exactly to compare once a tag is detected.

In Inference hooks file checks (beta, Claude Enterprise), a file frame whose `sensitivity_labels.type` is `found` includes `labels`, listing up to 16 Microsoft Purview sensitivity labels that Anthropic found. The AI security server compares each `label_id` with the GUIDs of the labels it blocks and denies on a match. In Python:

```python
def has_blocked_label(labels, blocked_guids):
    return any(label["label_id"] in blocked_guids for label in labels)
```

A `False` result needs care. The list can be empty or incomplete, so no match doesn't show that the file has none of the blocked labels. When `labels` is empty, the server applies the company's policy for unlabeled files. The set of blocked GUIDs must include each sublabel as well.